Sessions in Claude Managed Agents (beta) are stateful resources, and their transcripts persist until you delete them. As for zero data retention (ZDR), Managed Agents is not eligible. A single exception exists: self-hosted Managed Agents under Legacy ZDR. Both conditions of that exception matter, meaning the deployment is self-hosted and it is under Legacy ZDR.